Logs from a real-estate listing research agent show the stronger model writing about 1,600 tokens per consult with no limit set. The developer had seen Anthropic's figures of 4,200 to 5,900 tokens and suspects a misconfiguration.

Nothing needs fixing. The agent uses the Claude API advisor tool (`advisor_20260301`, beta), in which an executor model gets guidance from a more capable advisor model. The ~4,200 to 5,900 range is mean uncapped output on a hard reasoning benchmark, and such tasks draw substantially longer advice. Lighter workloads typically see 1,400 to 1,800 tokens.

Treat the benchmark as a way to size the savings ratio from `max_tokens` on the tool definition (roughly 7x at 2048, roughly 10x at 1024), not as a universal baseline. For this agent's own numbers, read `output_tokens` on the `advisor_message` entries in `usage.iterations` and validate any cap on the real workload.